Explicit case-retry semantics settle a question that arises whenever a Claude eval runner can re-run a failed case: which attempt supplies the grade, transcript and usage stored in the results. The default is strict scoring per attempt, under which a case that passes only on a retry is marked as failed. A developer can choose a different rule, but that has to be a deliberate decision.